Python programs can call the Claude API synchronously or asynchronously, and the Anthropic Python SDK provides a separate client class for each style. Synchronous code uses the class named `Anthropic`. A program written as async code instead constructs the class named `AsyncAnthropic`, reached from the imported module as `anthropic.AsyncAnthropic()`.

```python
import anthropic

# Async client
async_client = anthropic.AsyncAnthropic()
```